**Two attachment types, three ID prefixes**

Uploaded files in a claude.ai project don't all share one ID format when the Claude Compliance API lists them for a Claude Enterprise organization. An upload (`type` `project_file`) has an ID like `claude_file_01UaT9wBcDfGhJkLmNpQrSv7`, except in the new projects experience, where Claude coordinates work in one ongoing conversation and the prefix is `claude_proj_file_`. Plain-text documents (`type` `project_doc`) have just one format, seen in `claude_proj_doc_01YnT8sBcWvUtXzQpMkRfDgH`. The full set of prefixes is therefore `claude_file_`, `claude_proj_file_`, and `claude_proj_doc_`.